The `computer_toolset_20260801` toolset for computer use with Claude has a definition overhead measured in input tokens. With its default members, the individual tools inside the toolset, it adds about 4,590 tokens to a request on Claude Sonnet 5 and about 4,520 on the other supported models. The round figure is about 4,500. This amount covers two things: the definitions of the member tools and the tool use system prompt, which the API includes automatically to enable tool use.